**Avoiding a second round of customer approvals**

Deciding on refresh tokens after launch has a cost in Claude Platform's Linked billing beta: each customer who already linked has to go through approval once more (no unlinking beforehand) before you receive one. Making the choice ahead of the first link avoids that. Open the OAuth app's **Permissions** tab and enable **Offline access**, which permits the `offline_access` scope. Then request `billing:attribution offline_access` each time you send a customer to approve.